Which failures deserve a catch block? The developer of a PHP hotel-concierge chat on `claude-haiku-5-5` has five error codes on a whiteboard, all related to the conversation that the Claude API stores between turns, and plans a handler for each.

The app uses the SDK thread helper for message threads (beta), so only two handlers are needed. A continue request sends just the new messages, and when one returns `thread_not_found`, `thread_already_continued`, or `thread_continue_in_flight`, the helper recovers by itself. It replays the full conversation once, in a new create request that starts a fresh thread.

`thread_fingerprint_mismatch` and `thread_unsupported_request` are different: both reach the application's code. The first is a 400 error that appears, for example, when a continue request adds or drops `fallbacks`. For the second, a helper created with `unsupportedRequestBehavior` set to `continue_unthreaded` carries on without `thread` instead.